Lena's Claude Code mod, a plugin that draws a GPU-animated backdrop in the Desktop app's Code tab, changes a variable to switch its light from blue to orange, yet the light stays blue. Numbers reach a shader in three steps. The TypeScript shader file declares up to eight of them, each with its range:

```typescript
const { warm } = values({ warm: [0, 1] })
```

The mod's JavaScript render hook sets them through the `Shader` element's `values` prop, as in `values: { warm }`. When the mod's state changes, it must also ask for a redraw, which sends the new numbers. That was Lena's missing step:

```javascript
warm = 1 - warm
$.ui.invalidate('ui.render')
```

If she later needs more controls, such as size or speed, she has room for seven more declared numbers. `Shader` requires Claude Code v2.1.326 or later in the Code tab.